Every morning, the operations lead at a call center has to approve the same Claude billing link again before a call-scoring app can grade the day's transcripts. The app's developer inspects the token response and finds an access token, which lasts up to 1 hour, and nothing to renew it with.

The authorization request asked only for `billing:attribution`. In Claude Platform OAuth (in beta, and possibly not suitable for production use), the token endpoint returns a `refresh_token` only when the customer approved the `offline_access` scope, which gives the app a refresh token as well. On a billing connection, `offline_access` can't be sent by itself; it goes only together with `billing:attribution`. The `scope` value becomes:

```
billing:attribution offline_access
```

Once the customer approves that request and the app exchanges the code, the response includes `refresh_token`.